A strategy consultant is handed a forecast that credits a merged company with its full annual savings from the first year after closing. The deal looks attractive on that basis, and he wonders whether the timing is realistic.

The merger-model skill in Anthropic's anthropics/financial-services repository, part of the investment-banking plugin, flags this point in its notes: "Synergy phase-in is critical — Year 1 is often only 25-50% of run-rate synergies". Run-rate synergies are the full yearly amount once the benefits are completely in place, and phase-in is the schedule for reaching it. By that range, $100M of run-rate synergies would often mean $25M to $50M in Year 1. The skill says "often", so the range describes a common pattern and not a fixed rule. It has Claude gather the phase-in timeline along with expected revenue and cost synergies.